**Constructing `RouterQueryEngine` with `LLMSingleSelector`**

`RouterQueryEngine`, imported from `llama_index.core.query_engine.router_query_engine`, receives two arguments in the Claude Cookbook RouterQueryEngine notebook (March 1, 2024), a Python example with Claude. `selector` is set to `LLMSingleSelector.from_defaults()`, with `LLMSingleSelector` imported from `llama_index.core.selectors.llm_selectors`. `query_engine_tools` is a list of `summary_tool` and `vector_tool`, the `QueryEngineTool` objects that wrap the summary and vector query engines.

```python
from llama_index.core.query_engine.router_query_engine import RouterQueryEngine
from llama_index.core.selectors.llm_selectors import LLMSingleSelector

query_engine = RouterQueryEngine(
    selector=LLMSingleSelector.from_defaults(),
    query_engine_tools=[
        summary_tool,
        vector_tool,
    ],
)
```